Ingrid manages tooling for a newsroom. One group's policy on the Claude apps gateway permits Sonnet and another's permits Opus. She expected a data reporter in both groups to get both models, but he has only Sonnet.

With `policy_mode: layered` (Claude Code v2.1.316 or later on every gateway replica), the gateway merges each matching policy onto the ones below it in the `policies` list. Allow-lists, single values and blocks such as `sandbox` aren't combined. Each comes whole from the first-listed matching policy that sets it.

```yaml
managed:
  policy_mode: layered
  policies:
    - match: { groups: [reporters] }
      cli:
        availableModels: [sonnet]
    - match: { groups: [data-desk] }
      cli:
        availableModels: [opus, sonnet]
```

Here `reporters` is listed first, so its `availableModels` list wins. The two lists never add up. To give the reporter both models, Ingrid moves the `data-desk` policy, which names both, above `reporters`.